**Checking answers, comparing versions, finding errors**

Suppose a developer has two versions of one Claude prompt and wants to compare them. The same developer may also want to check the prompt's results against the answers that were expected, or look through its outputs for mistakes. All three tasks fall under prompt evaluation, which is automated testing that yields objective metrics on how effective a prompt is.